**The five managed-agent templates in claude-for-legal**

Anthropic's anthropics/claude-for-legal repository contains five Claude Managed Agent templates: `reg-monitor`, `renewal-watcher`, `diligence-grid`, `launch-radar` and `docket-watcher`. Each one divides its job among leaf workers, the subagents that an orchestrator calls. In every template, exactly one leaf worker holds the `Write` tool. Those workers are digest-writer, alert-writer, grid-writer, memo-writer and tracker-writer, matching the five templates in the order given.